**New here. We just started with Claude Platform on AWS. Where can I see how much we're using and spending, and how do I log in there?**

Use the Claude Console, Anthropic's web interface at https://platform.claude.com/. It shows usage, cost, and your workspaces for Claude Platform on AWS, the Anthropic-operated offering accessed through your AWS account. To get in, sign in by way of the AWS Console.

Teams moving over from Amazon Bedrock gain the Claude Console as part of the switch, and it gives them quota visibility and usage analytics. Keep the two destinations straight: the Claude Console is where you look at usage, cost, and workspaces, whereas your subscription and billing are managed in AWS Marketplace.